The reg-gap-analysis skill in Anthropic's ai-governance-legal plugin (repository anthropics/claude-for-legal) runs as a slash command followed by an argument:

```
/ai-governance-legal:reg-gap-analysis "EU AI Act high-risk provisions"
```

Three kinds of argument are accepted: the name of a regulation, regulatory text pasted in, or an attached document. The example above passes a name. The skill then compares that regulation with the organization's current AI governance posture.